`platform_memory_store_deleted` is the activity type that the Claude Compliance API uses to record that an agent memory store was deleted. It comes back from `GET /v1/compliance/activities` as a `PlatformMemoryStoreDeleted` object, which carries the string `memory_store_id` and an optional, nullable `workspace_id`. For very large stores, removal of the memory content may complete asynchronously.